Replay Theater, a Claude Code mod for stepping through the last turn's file edits, gets the "before" text of a Write tool call by reading the file from disk just before the write takes place. Files over 400 lines get no line matching: the step shows the old text as entirely removed and then the new text as entirely added. The mod is in the anthropics/claude-code-playground repository.